The patterns of the Messages API come first in the recommended learning order on Claude Platform, directly after a developer's first Claude API call. Their priority has a simple reason: every Claude integration uses them. Four other areas are left for later, when those basics feel comfortable. They are the Claude models, the features that Claude offers, the client SDKs (client libraries for languages such as Python), and the options for authentication.